A logistics chatbot calls the Claude API through a home-made HTTP wrapper, and its backup models seem to ignore the thinking and speed options set on the main request. The wrapper serializes every unset field as `null`.

That matters under the `server-side-fallback-2026-07-01` beta, which retries refused requests on models in the `fallbacks` list. A `null` on an entry tells the API to skip the request's value and give the attempt the model's default. This entry does so for `thinking`:

```json
{"model": "claude-opus-5", "thinking": null}
```

A library that fills gaps with `null` thus wipes `thinking`, `speed`, effort and task budget on every entry. `max_tokens` is different, because `null` there counts as not set. The chatbot team can strip null keys before sending or move to the SDK, which omits unset fields.